**What the Helius plugin provides**

The Helius plugin for building on the Solana blockchain offers three things, according to its listing in the Claude plugin marketplace. The first is live blockchain tools, the second is expert coding patterns, and the third is autonomous account signup. The listing's full description reads: "Build on Solana with Helius — live blockchain tools, expert coding patterns, and autonomous account signup".